**`spinnerTipsOverride` setting**

`spinnerTipsOverride` is a Claude Code setting, added in version 2.1.45, that customizes spinner tips. Its `tips` option takes an array of custom tip strings. Its optional `excludeDefault: true` option shows only those custom tips instead of the built-in ones.

```json
{
  "spinnerTipsOverride": {
    "tips": ["Run the tests before committing"],
    "excludeDefault": true
  }
}
```

In this example, only the one custom tip is shown.